# How to Register a Virtual Microphone with the Zoom Video SDK on Windows

The Zoom plugin for Claude, kept in the `partner-built/zoom-plugin` folder of the anthropics/knowledge-work-plugins repository, includes a Windows Video SDK example called "Send Raw Audio". It injects custom audio into a session through a virtual microphone: a `VirtualMic` class that implements `IZoomVideoSDKVirtualAudioMic`. Registration takes four steps.

```cpp
void StartVirtualMic() {
    IZoomVideoSDKAudioHelper* audioHelper = sdk->getAudioHelper();
    if (!audioHelper) return;

    VirtualMic* virtualMic = new VirtualMic();

    // Optional: set audio file
    // virtualMic->SetAudioFile("audio.pcm");

    ZoomVideoSDKErrors err = audioHelper->setExternalAudioSource(virtualMic);
    if (err != ZoomVideoSDKErrors_Success) {
        std::cout << "setExternalAudioSource failed: " << err << std::endl;
        return;
    }

    audioHelper->startAudio();
}
```

1. **Get the audio helper.** Ask `sdk->getAudioHelper()` for an `IZoomVideoSDKAudioHelper*`, and leave the function if the pointer is null.
2. **Create the microphone.** Construct a `VirtualMic`. If it should play a file, call `virtualMic->SetAudioFile("audio.pcm")` at this point, before the next step. The call is optional, which is why it appears commented out.
3. **Make it the audio source.** Pass the object to `setExternalAudioSource()`, which returns a `ZoomVideoSDKErrors` value. Anything other than `ZoomVideoSDKErrors_Success` makes the example print the error and return, so audio is never started after a failed registration.
4. **Start audio.** Call `audioHelper->startAudio()`. This step is required, because it triggers the microphone's `onMicStartSend` callback. The example names a missing `startAudio()` call as the cause when no audio comes out.